An overnight test of a wine club's ticket sorter died at ticket 37. The developer had reused the production function, which raises an error whenever Claude declines a request, so the remaining tickets were never scored.

Evaluation code should treat a decline differently. A declined Claude API response has `"refusal"` as its `stop_reason`, and Anthropic's Python evaluation function for Claude Haiku 5.5 records that as a wrong classification and returns normally:

```python
usage = message.usage
if message.stop_reason == "refusal":
    return "", "", False, usage
```

The four values stand for the summary, the intent (category label), whether the prediction was correct, and token usage. The first two are empty, and `False` counts the ticket against accuracy, so a single refusal cannot halt the run. Usage still comes back because some refusals are billed, and cost per classification is calculated from those token counts.